Luis runs a documentation site that publishes from a dedicated branch in the same repository as the product code. An agent now works on the team's open pull requests, and he takes it for granted that it can only commit to the branch of the pull request it is handling.

That isn't how PR Steward's access is drawn. PR Steward acts on github.com as the Claude GitHub App, and in an Anthropic-hosted environment a session can push to any branch in the pull request's repository that GitHub lets that app push to. Anthropic's service allows pushes to a branch other than the pull request's and leaves the decision to GitHub's branch rules.

If Luis wants the publishing branch guarded, he sets branch rules on it. To have GitHub enforce reviews there, he requires reviews and keeps the Claude GitHub App off the ruleset's bypass list.